**Marketplace plugins in Claude Cowork are defaults**

A plugin from the Anthropic marketplace in Claude Cowork is a strong default, not a final answer. The skills and connectors inside it use a generic version of the workflow, while a team has its own templates, definitions and steps. Any installed plugin can be shaped to match those.